A missing item, a bad argument and an authentication failure are different problems, and an agent running an Agent Skill script should be able to tell them apart. The script makes that possible by ending with a different status value for each kind of failure and by explaining every value in its `--help` text, where the agent can learn the meanings. These documented, distinct values are the script's meaningful exit codes.